Priya Raman, employment counsel at a mid-sized retailer, finished setting up Anthropic's Employment Counsel plugin months ago. Now one detail is out of date, and she has no wish to sit through the full setup again or edit a configuration file by hand.

The plugin, named employment-legal in the GitHub repository anthropics/claude-for-legal, includes a `customize` skill for this case. It changes one thing in the employment practice profile, the saved settings the plugin works from, without re-running the whole cold-start interview and without hand-editing YAML. She types:

```
/employment-legal:customize
```

An optional argument can follow the command: a section name, or a description of the change she wants. The skill's description also names phrases that call for it: "change my [thing]", "add a jurisdiction", "update my profile", "edit my config" and "customize".